Dan Galperin, CEO and Co-founder of the healthcare software company League, explained in a Q&A with Anthropic why League chose Claude. In his account, what Anthropic has built covers the whole arc of healthcare tech work in one place, end to end: research, brainstorming, execution, validation, design, security and more. It also connects through MCP to the dozens of other tools League already uses every day. Galperin said League's engineers now spend their time on harder problems because the company trusts Claude with the execution.